**Strict objects in a Claude Code plugin manifest**

Strict objects are the parts of a Claude Code plugin's `plugin.json` that reject keys Claude Code doesn't recognize. Four kinds of object are strict: `userConfig` options, `channels` entries, `lspServers` configs and `monitors` entries. An unknown key inside any one of them counts as an error, and the plugin doesn't load. The top level of the manifest is handled differently, since an unrecognized field there is stripped and the plugin still loads.